**Q: I'm new to this. When a Claude Tag token reaches my gateway, what in it tells me who is calling?**

Look at the token's subject, the `sub` claim. In a Claude Tag identity token the subject identifies one agent, and it has this form:

```
wimse://identity.anthropic.com/org/<YOUR_ORG_ID>/agent/<AGENT_ID>
```

Two identifiers are embedded in it. The organization ID is the `org_` segment, and the agent ID at the end is a `cagt_` ID. Anthropic's Claude Tag custom gateway sample (anthropics/claude-tag-wif-gateway-sample) verifies the token first, then uses this subject to map the caller to a principal, meaning an identity in your own system with a set of services it may use.